The expression `next((b.text for b in response.content if b.type == "text"), "")` extracts the reply from a Claude API response in the Anthropic Python SDK. It walks the content blocks, skips any whose `type` is not `"text"`, and returns the text of the first match. If no text block exists, the second argument to `next` supplies an empty string.

```python
import anthropic

client = anthropic.Anthropic()
response = client.messages.create(
    model="claude-opus-5-6",
    max_tokens=16000,
    messages=[{"role": "user", "content": "Name a famous bridge."}],
)
reply = next((b.text for b in response.content if b.type == "text"), "")
```